Zoho Books `get_organization` returns three locale fields, according to the currency and locale rule of Anthropic's Small Business plugin: `country_code`, `currency_code` and `fiscal_year_start_month`. The last of these is a zero-based month index in which `0` is January. It marks the start of the year, so the financial year end is the last day of the month before that index. A value of `0` therefore gives a year end of 31 December.